The built-in browser (`builtinBrowserEnabled`) in Claude Desktop changed with v6.28899.2 (2026-11-19) for third-party (3P) deployments where Auto mode is available. Each click and drag went to Auto mode's safety check, whatever the permission mode. The organization's provider ran every check, which added usage. When the check gave no verdict, the click was refused.